**An updated Node that sandboxed builds cannot run**

A front-end engineer updates Node on Windows, and afterwards her sandboxed commands cannot read the new `node.exe` in `Programs\nodejs`. Restarting the session changes nothing.

The Anthropic Sandbox Runtime's profile read grant (Windows alpha) opens listed profile directories to sandboxed commands, and in some of them it grants the children one by one. Anything created or replaced later directly in such a directory stays unreadable until the grant runs again. The same applies to a tool newly installed under `%LOCALAPPDATA%\Programs` or a new shim in `%LOCALAPPDATA%\pnpm`.

Restarting does not help because `initialize()` re-runs the grant only when its state is outdated or incomplete, and hers still reads as current. She first closes every sandbox session, then runs one of `/sandbox install`, `windows-install`, `grantWindowsProfileRead()` or:

```
srt-win profile grant
```